**Q: To change a workspace's rate limit in the Anthropic Go SDK, I pass the workspace ID to `RateLimits.Update`, same as I did for `List`, correct?**

That's the mistake to avoid. The positional string argument of the beta method `client.Beta.Organization.Workspaces.RateLimits.Update` is the rate limit ID, not the workspace ID. After it comes an `anthropic.BetaOrganizationWorkspaceRateLimitUpdateParams` value. The method calls POST /v1/organizations/workspaces/{workspace_id}/rate_limits/{rate_limit_id} and returns a `*anthropic.BetaWorkspaceRateLimit`. `List` on the same sub-service does take the workspace ID in that position, and because both IDs are plain strings, the Go compiler accepts either one.

```go
// params is an anthropic.BetaOrganizationWorkspaceRateLimitUpdateParams value
limit, err := client.Beta.Organization.Workspaces.RateLimits.Update(ctx, rateLimitID, params)
```